**Q: Who are Thomson Reuters' products for, and how many people use its AI tool?**

Thomson Reuters builds software and research tools for legal, tax, accounting and compliance professionals. Its AI-powered platform is called CoCounsel. When Anthropic published its Q&A with Thomson Reuters CTO Joel Hron, CoCounsel had recently crossed one million users, a figure that the Q&A said made it one of the most widely adopted AI tools in professional services. Anthropic's related case study describes CoCounsel as a legal AI platform and says that Thomson Reuters uses Claude in Amazon Bedrock as part of its strategy to power it.